Lucas, a technical writer volunteering on an open-source Model Context Protocol (MCP) SDK, has written a getting-started guide and wonders how much more the project needs.

The answer depends on the target tier under SEP-1730, the MCP SDK tiering proposal created on 2025-10-29. Tier 2 ("commitment to be fully supported") calls for basic documentation covering core features. Tier 1 ("fully supported") calls for comprehensive documentation with examples for all features.

Both tiers also require a published dependency update policy, so Lucas should make sure one exists whichever tier the project pursues. If the maintainers aim for Tier 2, he checks that the core features are covered. If they aim for Tier 1, he lists every feature and adds an example for each. SEP-1730 is Final and records the design as accepted; later protocol changes appear in the current specification and changelog.